**I'm on Pro and a coworker keeps talking about dynamic workflows in Claude Code, but they seem to be off for me. Did I break something?**

Probably not. The `enableWorkflows` setting is unset by default, and with no value, dynamic workflows are on for everyone except Pro plan users, for whom they start off. To override your plan's default, add this Boolean to a settings file (user, project, local, or managed all accept it):

```json
{
  "enableWorkflows": true
}
```

Use `false` to go the other direction and turn workflows off for yourself. A `true` won't help while something else disables them, such as `disableWorkflows`, your organization's workflows policy, or the `CLAUDE_CODE_DISABLE_WORKFLOWS` environment variable.